**Skills view in Claude Tag analytics: announcement**

The Skills view is an addition to Claude Tag analytics that Anthropic announced in its changelog on October 26, 2026. The entry carried the beta label and the title "Claude Tag analytics show which skills get used." The view covers the skills that an organization has attached in its Slack channels and reports how often Claude runs each of them.